Go code that streams events from a Managed Agents (beta) session cannot borrow its method name from the other SDKs by capitalizing it. Python and TypeScript call the method `stream`, and while `list` becomes `List` and `send` becomes `Send` in Go, `stream` does not become `Stream`. The Go name is longer: `StreamEvents`, for session events and for session thread events alike.

```
client.beta.sessions.events.stream         # Python, TypeScript
client.Beta.Sessions.Events.StreamEvents   # Go
```